**Status of `capabilities.extensions` on older MCP versions**

The `capabilities.extensions` field is not part of the published schemas for Model Context Protocol (MCP) versions `2025-11-25` and earlier. Supporting it on these versions is not required for conformance. SDKs that are able to carry the field through the `initialize` handshake are still encouraged to do so, because that lets extensions work consistently across protocol versions.